**Anthropic.Vertex 1.0.6 (2026-12-09)**

Version 1.0.6 of Anthropic.Vertex, the Vertex AI package of the Anthropic C# SDK, was a performance release dated 2026-12-09. It made the client allocate less memory for large image and PDF requests. With that change, request bodies stopped escaping `+`, `<`, `>`, `&`, `'`, backticks and most non-ASCII text as `\uXXXX` sequences. The JSON means the same as before.